Foundation Scoping, the budget capability of the Litera connector for Claude, is exposed through ten tools that all begin with the prefix `foundation_scoping__`. Seven have names starting with `budget_`, and the remaining three are `client_search`, `matter_search`, and `get_nomenclatures`. They require the matching Litera Foundation product. The full names are:

```
foundation_scoping__budget_search
foundation_scoping__budget_get_summary
foundation_scoping__budget_get_details
foundation_scoping__budget_get_categories
foundation_scoping__budget_get_progress
foundation_scoping__budget_get_total_realised_value
foundation_scoping__budget_get_warnings
foundation_scoping__client_search
foundation_scoping__matter_search
foundation_scoping__get_nomenclatures
```